Four outcomes can be recorded when a buyer closes a round of supplier bids in Anthropic's claude-for-manufacturing plugin. The allowed values are `award`, `split_award`, `no_award` and `rebid`, so a decision to award nothing or to bid again is recorded just as an award is. These values belong to the `decision` enum, which the plugin's supplier-bid contract marks as required on every selection record, the record of the buyer's stated choice.